**A named fix versus an open question**

If a user says exactly which tool description to rewrite, no transcript analysis is needed for that round of eval hill-climbing on a Claude-powered app; the change goes straight into `vN/change.md`. The same shortcut applies when the previous result makes the next move obvious. When the cause of failures is still unknown, transcripts must be read, and doing that in the main session would pile their content into its context. That reading is delegated each round to one newly spawned analyzer subagent, created through the Claude Code Task tool.